# Where the work runs: cloud sessions, Claude Tag and channels in Claude Code

Five Claude Code features connect to systems outside the terminal: channels, cloud sessions, Claude Tag, standard MCP servers and Remote Control. Each suits a different kind of work. Three of them are easiest to tell apart by asking whether a new session is created.

A **cloud session** runs a task in a fresh cloud sandbox that is cloned from GitHub. It fits self-contained, asynchronous work that you hand off and check on later.

**Claude Tag** also produces a cloud session, but the trigger is an `@Claude` mention in a channel or thread. Its strength is starting a task straight from a team conversation.

A **channel** creates no new session. It is an MCP server that pushes messages from non-Claude sources into the local Claude Code session you already have running. It does not wait to be polled either: the event arrives in the open session on your machine.

Because of this design, a channel delivers events only while that session is open. An always-on setup means running Claude Code in a background process or a persistent terminal.

Channels are in research preview. They need Anthropic authentication through claude.ai or a Console API key, and feature-flag fetching must stay on. They are not available on Amazon Bedrock, Google Cloud's Agent Platform or Microsoft Foundry. Team and Enterprise organizations must enable them explicitly, and no channel runs until a user opts it in for the session with `--channels`.